# Questions and answers on separating ZDR traffic for end customers

These answers apply to platforms that offer zero data retention (ZDR) to their customers (end customers) on the Claude models covered by the Platform Zero Data Retention terms.

**Can eligible and ineligible end customers share a workspace?**
No. Eligible customers' requests pass through a workspace with ZDR, and the rest pass through another with 30-day retention.

**An eligible customer serves Claude to its own customers. Is all of its traffic ZDR?**
Only its internal use qualifies. Route its remaining requests through the 30-day retention workspace.

**Does acceptance leave the Default Workspace untouched?**
It doesn't. With Legacy ZDR, accepting the terms in the Verification Portal grants access with ZDR to the covered models. Once on, it applies to each workspace without 30-day retention in the organization serving end customers, the Default Workspace included. Prepare the ineligible customers' workspace before sending their requests to those models.

**Is the workspace always the dividing line?**
It is on the Claude API, Claude Platform on AWS and Claude Models on Google Cloud (Anthropic managed). Amazon Bedrock needs an AWS account per group. Claude Models on Google Cloud (Google managed) needs a Google Cloud project per group. Microsoft Foundry needs an Azure subscription per group, and eligible customers go in one with Legacy ZDR. On those three, give your Anthropic account team the account IDs, subscription IDs or project numbers, stating which group each project serves.

**When must ineligible traffic move on those three platforms?**
Move it before accepting, or right away if you've accepted, because ZDR can cover the whole account, project or subscription and can begin any time afterward. A model with a later date from Anthropic can have its traffic moved by that date.